The sponsor of a Model Context Protocol (MCP) SEP carries the obligation, under SEP-2484 (created 2026-03-27), to ensure that a conformance test gets written. SEP-2484 chose this role because the sponsor already shepherds the SEP through review, tracks the reference implementation and manages status transitions. The new duty is a small addition to an existing role and has a clear owner. It applies to Standards Track SEPs that change observable protocol behavior. Ensuring the test exists differs from writing it, and in practice the SEP author is often best positioned to write it.